**Scheduled task for incident reviews in Claude Cowork**

A scheduled task in Claude Cowork runs work on a recurring timetable. Create one by asking Claude or by opening Scheduled in the sidebar. This example runs `/incident-review`, a skill you saved earlier, on newly closed war rooms:

```
Set up a scheduled task for every weekday at 9am: check for any #inc- channel marked resolved in the last 24 hours, run /incident-review on it, and write the draft to Support/Incidents/<incident-id>/customer-review.md.
```

If the task uses a folder on your computer, keep the computer on and awake with the Claude desktop app open.